**We moved from Amazon Bedrock to the Claude API and our cache writes went up. Why?**

*Three of our teams send the same long system prompt. On Bedrock they seemed to benefit from each other's cached prefix. Now each team has its own workspace and appears to start cold.*

The isolation boundary for prompt caching depends on the platform. Amazon Bedrock and Claude Models on Google Cloud (Google managed) separate caches by organization only. The Claude API, Claude Platform on AWS and Microsoft Foundry also separate them by workspace, so each of your three workspaces builds its own cache and has to write the prefix itself.

One rule holds on every platform: two different organizations never share a cache, even when their prompts match exactly.